A language tutoring app sends the same long lesson plan as its system prompt on every turn. Students often wander off for twenty minutes between exercises, and the Java developer wants a say in how long the stored lesson plan is kept for reuse.

Prompt caching in the Claude Java SDK has a setting for this: the TTL (time to live) on the `CacheControlEphemeral` marker. It is optional. When set, it goes through `.ttl(...)` on the builder and takes `CacheControlEphemeral.Ttl.TTL_1H` or `CacheControlEphemeral.Ttl.TTL_5M`. With twenty-minute gaps, the one-hour value suits the app:

```java
.systemOfTextBlockParams(List.of(
    TextBlockParam.builder()
        .text(lessonPlan)
        .cacheControl(CacheControlEphemeral.builder()
            .ttl(CacheControlEphemeral.Ttl.TTL_1H)  // optional; also TTL_5M
            .build())
        .build()))
```

Dropping the `.ttl(...)` line is also valid, since the marker builds without it.